New to administering claude.ai, the operations lead of a used-car marketplace wants to build a tailored set of permissions for the people who check the security review, and cannot find where to begin.

Custom roles are set up on the Roles settings page (https://claude.ai/admin-settings/roles) under **Organization settings** in claude.ai, and they are assigned to groups on that same page. Each custom role has an **Admin permissions** tab. **Owner access** is one row on the tab. Where it is present, **Security posture** is another row, with the settings **Can view** and **Can manage** for the Security posture page.

The lead picks **Can view** for people who only read the page, or **Can manage** for people who also attest and clear attestations. Either setting takes effect only for members whose role type on the Members page is **Custom**.